**Q: Does the legal-clinic plugin treat any practice areas as more sensitive than others?**

It does. The `cold-start-interview` skill in Anthropic's `legal-clinic` plugin (anthropics/claude-for-legal on GitHub) says that immigration, criminal defense, domestic violence, family and some civil rights matters carry confidentiality and security expectations beyond the baseline. The risks it names are adversary exposure risk, subpoena risk and safety risk for survivors. During setup, the clinic confirms whether any of its practice areas requires additional safeguards. The skill offers three examples: limiting which facts are put into sessions, applying additional redaction, or not using the plugin for a given case type at all. This confirmation is due before any student uses the plugin on a real client matter.